**Which signals describe a customer's EFS standing?**

"We already get a webhook, so that should be the whole picture for our Enterprise Frontier Safeguards customers, right?"

The webhook is only one of three parts. A platform offering Anthropic's Enterprise Frontier Safeguards (EFS) works with status values, features, and a status change event.

- **Status values** are read from `programs.efs.status` on the customer's user profile; `rejected` is one of them.
- **Features** are worth watching because one you rely on can read `inactive`.
- **The status change event** is `user_profile.program_status_updated`, shown as **Program status updated** in the Claude Console. It arrives through organization webhooks, which are available only on Claude Platform.

Because the event doesn't cover every change, keep retrieving user profiles on a schedule. The status you retrieve can also be newer than the event.